`AsyncAnthropicFoundry` is the client class that places the anthropics/commerce-agents `ShoppingAgent` on Microsoft Foundry. It takes a `resource` and an Azure API key in `api_key`; for Entra ID, the repository's deployment guide says to use `azure_ad_token_provider=`. The guide's example also sets `memory_model` to `claude-haiku-4-5`.

```python
from pathlib import Path

from anthropic import AsyncAnthropicFoundry
from shopping_agent import ShoppingAgentConfig
from shopping_agent_runtime import ShoppingAgent

common = dict(backend=your_backend, skills_dir=Path("shopping-agent/skills"))

agent = ShoppingAgent(
    **common,
    config=ShoppingAgentConfig(memory_model="claude-haiku-4-5"),
    client=AsyncAnthropicFoundry(resource="your-resource", api_key="your-azure-key"),
)
```